**Custom code blocks through the Softr connector**

The Softr connector lets Claude write a custom code block that extends a page of an app built in Softr, an AI app builder. Any page of the app can be extended this way. Every version of the code block is saved, so the user can roll back to an earlier one.